**We scoped Inference hooks to a few custom roles. I assumed traffic from our API keys would still be inspected, since keys don't have a role to leave out. Is that right?**

No, it works the other way. In the Compliance API response from `GET /v1/compliance/organizations/{organization_id}/settings`, the `inference_hooks_configuration` setting has a boolean named `rbac_inclusion_enabled`. It tells you whether inspection is limited to members of selected custom roles. For as long as it is true, a request that isn't tied to a member goes uninspected, and requests made with an API key are an example of that.

Roles excluded from inspection are not reflected in this setting. It is present only while `inference_hooks_enabled` is true and an endpoint has been saved.